Three values come back from the Zoom Server-to-Server OAuth token request shown in the Zoom plugin for Claude: `access_token`, `expires_in` and `scope`. To identify the app making that request, `ZOOM_CLIENT_ID` and `ZOOM_CLIENT_SECRET` are joined as `ZOOM_CLIENT_ID:ZOOM_CLIENT_SECRET`, converted to base64 with `Buffer.from(...).toString('base64')`, and sent after the word `Basic`. This is the `Authorization: Basic` header that `getToken` builds in the example titled "S2S OAuth with Redis Caching (Production Pattern)".